**Q: When I start Claude Code in `~`, my `.claude/settings.local.json` rules kick in immediately with no trust step. Is that special treatment?**

It is. In your configuration home, Claude Code applies that folder's `.claude/settings.local.json` right away, without running git to check whether the file is tracked and without waiting for workspace trust. Your configuration home is your home directory, or a directory whose `.claude` subdirectory you've set as `CLAUDE_CONFIG_DIR`.

One case loses the shortcut. If that `CLAUDE_CONFIG_DIR` directory sits inside a git repository and Claude Code keeps your local settings at the repository root instead, it holds the rules as it would anywhere else.